A geneticist's project is already running, and she has one free week to prepare for hard choices and setbacks ahead. She asks which planning steps suit work in progress and whether they fit that week.

In the scientific-problem-selection skill, part of the Bio-Research plugin in Anthropic's knowledge-work-plugins GitHub repository, Skills 5-7 of the nine are the ones for navigating a current project. Skill 5, Decision Tree Navigation, plans decision points and the "altitude dance"; the skill also describes Skill 5 as navigating between execution and strategic thinking. It produces a Decision Tree Map in 2 days. Skill 6, Adversity Response, prepares for crises as opportunities and produces an Adversity Playbook in 2 days. Skill 7, Problem Inversion, navigates around obstacles and produces a Problem Inversion Analysis in 1 day.